**Remote Control and expired server credentials**

Remote Control, the Claude Code feature behind `claude remote-control` sessions, got better recovery from an expired server credential in version 2.1.288, released October 2, 2026. Sessions stayed connected while the credential was being renewed. If renewal gave up after a server outage, the sessions were kept.